**`client.messages.batches.results` in the Anthropic Python SDK**

`client.messages.batches.results(batch.id)` lets you iterate over the results of a Claude Batch API job. For each item `res`, confirm that `res.result.type == "succeeded"` before using it, then read the response from `res.result.message`, for example token counts at `res.result.message.usage`. The `res.custom_id` field names the request that a result belongs to. That field mattered in the Claude Cookbook's cost optimization example (August 9, 2026), where results arrived in a different order than submitted. Below, `client` is an `anthropic.Anthropic()` instance and `batch` is the submitted job.

```python
for res in client.messages.batches.results(batch.id):
    if res.result.type == "succeeded":
        print(res.custom_id, res.result.message.usage)
```